**Q: A developer on my team works in one workspace of our Claude Console organization and wants an `org:admin` token from the `ant` CLI. How much reach would that give them, and can they get one on their own?**

It would reach the whole organization. A usual `ant` CLI sign-in works inside a single workspace. An admin sign-in, meaning one that carries the `org:admin` scope, can make changes across the entire Claude Console organization, well beyond the workspace your developer uses day to day.

Whether they can get the token depends on their role. A person needs the admin role in the organization to sign in with `org:admin`, so a developer who doesn't hold that role can't sign in with the scope.